No request parameter among `max_tokens`, `server_timeout_minutes` and a server tool's `max_uses` bounds a turn that stretches over many Claude API calls, because each one limits only the request that carries it. Consider a loop that drafts a long manual and continues after every pause: those three settings leave the number of continuations open. The fix, when using the Resumable Messages beta, is for the loop to hold its own ceiling for the whole turn, accumulate `usage` as responses arrive, and quit when the ceiling is reached.